# How to set up dynamic workflows for a Managed Agents agent

Dynamic workflows lets an agent in Claude Managed Agents write a workflow, a program that runs many other agents, and start runs of it. These steps prepare an agent to use the feature.

1. **Check your platform and send the beta header.** Workflow runs are in beta on the Claude API, Claude Platform on AWS, and Claude Models on Google Cloud (Anthropic managed). The beta header is `managed-agents-2026-04-01`.

2. **Turn the feature on.** The `workflows` setting in the agent's `multiagent` block switches dynamic workflows on or off. The C# and Go SDKs capitalize both names, as `Workflows` and `Multiagent`.

3. **List any predefined agents.** A run can use two kinds of agent. The workflow program defines inline agents itself. Predefined agents are ones that you supply, in the `predefined_agents` list of `workflows`. Java and PHP call this list `predefinedAgents`, and C# and Go call it `PredefinedAgents`.

4. **Say how runs should do the work.** The agent writes each workflow, but you can guide it. For example, tell it how to split the work and what to do when one of the run's agents fails.

5. **Decide whether you want to see a plan first.** The agent starts a run in the same turn in which it writes the workflow, so no approval step comes between the two. If you want a review, give the agent an instruction such as this one:

```text
Before you start a workflow run, describe the run to me and wait for my approval.
```